Comparing two Claude models on context window, price and latency does not require visiting a page for each. One page on platform.claude.com carries those values for all Claude models, along with the current model IDs that identify them. A developer who wants to confirm a model ID before putting it in Claude API code can look there too. The page is the Models Overview, found at `https://platform.claude.com/docs/en/about-claude/models/overview.md`.